**The new task's description is missing from the result**

*After Claude calls `TaskCreate` in my Python Agent SDK app, I show the task's description on screen. Sometimes that key just isn't in the output. What should I do?*

Read `task.description` from the output first, and when it's absent, use the description in the streamed `tool_use` input, meaning the arguments Claude passed to the tool. Below, `output` is the tool's result dict and `tool_input` is that streamed input:

```python
task = output["task"]
text = task.get("description") or tool_input["description"]
```

The key is optional and depends on versions. It requires Python Agent SDK 0.2.177 or later, and if you set the `cli_path` option, that Claude Code build should be v2.1.317 or later.